Two routes deliver signed log heads to a verifier of the beta Access Transparency log: establishing the latest checkpoint, and fetching an inclusion proof, whose response may carry a checkpoint other than the one you hold. The second kind is unusable until its signatures pass and a consistency proof links it to your history. Whichever route it came by, the very first test is an exact byte comparison of its opening line with the string you built from your organization UUID, and any mismatch ends in rejection. That is the origin line check.